**Decision guide: does Enrichr MCP Server fit the job?**

Enrichr MCP Server is a Model Context Protocol (MCP) server in the Claude marketplace that performs gene set enrichment analysis with the Enrichr API. Four questions help to settle whether it suits a given piece of work.

**Is a particular Enrichr library required?** Library choice should not be an obstacle, because the server supports every gene set library that is available from Enrichr.

**Does the work need non-significant results as well?** This is the main limit to check. The server hands back only results that are statistically significant, with the cutoff set at adjusted p < 0.05, and it returns them for LLM tools to interpret. A project that needs only the significant findings is well matched. A project that has to examine results at or above the cutoff will not receive them from this server.

**In what form should the results arrive?** Output can be configured in one of three formats, named detailed, compact and minimal. If the results are wanted as a file, the server can export them to TSV (tab-separated values).

**Does it matter who published the plugin?** The marketplace gives Enrichr MCP Server the developer tier "Verified". That tier means the plugin comes from a developer whose identity Anthropic has verified.